**We've got big hosts. How do I get one self-hosted Claude Code runner to take several sessions at once, ideally from different people?**

Pass `--capacity <n>`, which sets the maximum number of concurrent sessions that the runner handles. The default is `1`, and the flag has no environment variable, so it has to go on the command line, for example `--capacity 4`.

A higher capacity doesn't mix owners, though: all sessions on a runner belong to the same locked owner. Also keep the value identical on every runner in an environment instead of sizing it per host. Self-hosted environments, where runners execute cloud sessions on your own hosts, are in public beta on Team and Enterprise plans.